**How to set up an AI governance framework in a life sciences organization**

Anthropic's Enterprise AI Transformation Guide for Life Sciences places governance after the compliance frameworks are in place, as the means of putting them into practice. In the guide's words, a good framework "enables innovation while managing risk through policies that balance protection with productivity." It names four key components.

1. **Set access controls.** Decide who can use AI systems and what data they can reach. Use role-based permissions, aligned to each person's responsibilities and to the sensitivity of the data.

2. **Write usage guidelines.** State which applications are acceptable, and explicitly prohibit the problematic ones. The guide gives two examples of uses to prohibit: putting confidential IP or patient data into public AI models, and making consequential decisions without human review.

3. **Define quality standards.** Set review requirements and accuracy thresholds. These standards should say when an output needs human verification and when it can proceed.

4. **Establish compliance protocols.** These have to meet regulatory requirements across jurisdictions, from GDPR to FDA regulations and GxP (Good Practice) standards.

On timing, the guide argues for starting early: the sooner an organization prioritizes governance, the more durable its AI program will be.

Anthropic points to its own practice in the same discussion, saying that governance is core to how it builds. The company says it was one of the first AI companies to earn ISO 42001 certification for responsible AI. It also says that it publishes the policies, evaluations, and risk reports behind its models so that customers can hold it to them.